**My sequence is drafted and logged. Where does outreach-composer point me next?**

It points to three related skills in Anthropic's small-business plugin, each with a plain phrase you can say. The natural next step is "update the CRM," which leads to `crm-autopilot`, a skill that keeps the next-step queue current as replies come in. "Leads are going cold" leads to `speed-to-lead`, which catches the responses fast. "Find me customers" leads to `lead-finder`, for when the current list runs dry. The outreach-composer skill also limits the suggestions: Claude is told to offer at most three, and to skip any offer that the owner already declined in that session.